What it costs to keep Claude inference in the US depends on the platform. Amazon Bedrock and Claude Models on Google Cloud (Google managed) are operated by partners and have regional pricing of their own. On Claude Models on Google Cloud (Anthropic managed), Claude Platform on AWS, and the first-party Claude API, a request with `inference_geo: "us"` to a Claude 4.6 or later model costs 1.1x the standard rate. That multiplier is Claude's data residency pricing.